**Q: We already have an OAuth client from our Agent Platform deployment. I'll just reuse it for in-app Google sign-in to the Anthropic-managed service, right?**

Create a new one. A fresh client keeps Claude Desktop from reusing an earlier sign-in that has broader access, so make one even though you have a client for Google Cloud's Agent Platform (formerly Vertex AI).

For Claude Desktop on 3P (set up for third-party inference) with Claude Models on Google Cloud (Anthropic managed), open the Google Cloud console and go to **APIs & Services > Credentials**. Click **Create credentials > OAuth client ID** and select **Desktop app** as the application type. Copy both the client ID and the client secret, because you enter both when you configure the app. In-app sign-in needs Claude Desktop 19.28495.1 or later.